**Shadow mode** is an option of **Mode**, under **Failure handling** on the Inference hooks settings page for Claude Enterprise organizations. Selecting it and then turning on **Enforce verdicts** sends prompts to the organization's AI security server while a deny blocks nothing. The page displays a **Shadow mode — not blocking** badge for as long as it is active. Setting **Mode** back to **Allow the request** or **Block the request** ends it, and verdicts are enforced again once enforcement is on.